A large translation fan-out depends on agents obeying the rulebook, "not on three files going well", so a port that turns out right only because its implementer disregarded the rules counts as a failure. To check obedience, two adversarial reviewers report each deviation with its rulebook section, working alongside one implementer and one fixer on unchanged production prompts. Anthropic's Claude Code Migration Kit calls this the pilot run, and `prompts/03-stress-test.md` runs it beside the bakeoff on the same files.